**Where does the Zoom plugin for Claude keep its list of Zoom user-management endpoints, and what is that list based on?**

The Zoom plugin sits in the partner-built folder of Anthropic's knowledge-work-plugins GitHub repository, and its Zoom Users API reference is the file `skills/rest-api/references/users.md`. That file is an endpoint inventory: tables of HTTP methods, paths, summaries and operation IDs. It describes itself as mirroring the official Zoom API Hub OpenAPI document for the Users product area, which it locates at https://developers.zoom.us/api-hub/users/methods/endpoints.json. The base URL it gives for the listed endpoints is `https://api.zoom.us/v2`. Authentication details are kept in a separate file of the plugin, `authentication.md`.